An eval's noise floor is defined on the target metric as half the width of the 95% confidence interval (CI) of the paired difference. It is evaluated at the current n × R, where n counts cases and R counts reps, the repeated runs of each case. The input is the baseline run of the Claude API prompt or configuration, at the rep count that run actually used. A baseline executed with 2 reps therefore yields a noise floor for R = 2, whatever count is planned for later.